**Fewer macOS permission requests from Claude Desktop**

The help desk at an architecture studio keeps getting tickets from Mac users who are puzzled that Claude asks for Screen Recording and Accessibility access. Nobody there uses the features behind those requests.

On third-party deployments, two macOS keys added in Claude Desktop v3.6556.1 (2026-10-22) switch them off:

- `quickEntryScreenshotsEnabled` set to `false` turns off screenshots, along with the Screen Recording request.
- `quickEntryFileSharingEnabled` set to `false` turns off attaching the file that is open in another app, along with the Accessibility request.

Each key applies in two places: Quick Entry and @-mentions of an app's window. To remove both requests, the studio's administrator sets both keys to `false`, knowing that staff also lose those two features there.